**Q: What curl time limit should I start from for a non-streaming Claude call on Microsoft Foundry or Google Cloud (Google managed)?**

Anthropic's curl examples of the Claude Messages API for both platforms use `--max-time 600`. Those examples are non-streaming, with `"stream": false` in the JSON body. The flag is an option of curl itself, so it sits on the command line and not in the headers or the body. On Microsoft Foundry it looks like this:

```bash
curl https://$ANTHROPIC_FOUNDRY_RESOURCE.services.ai.azure.com/anthropic/v1/messages \
    -H 'Content-Type: application/json' \
    -H 'anthropic-version: 2026-10-21' \
    -H "api-key: $ANTHROPIC_FOUNDRY_API_KEY" \
    --max-time 600 \
    -d '{"max_tokens": 1024, "messages": [{"content": "Hello, world", "role": "user"}], "model": "claude-opus-5-5", "stream": false}'
```

The Google managed example, which posts to the `claude-opus-5-5:rawPredict` URL on `aiplatform.googleapis.com`, sets the same value.